**Q: Which Claude Code release brought in Fable 5.1, and what does that model cost?**

Claude Code 2.1.257 added Claude Fable 5.1, whose model ID is `claude-fable-5-1`, and made it the default Fable model in that release. The model has a 1M context window. Its price is listed as $10/$50 per Mtok, where Mtok means a million tokens, and cache reads cost $0.25/Mtok. That cache-read figure belongs to Claude Fable 5.1 specifically, since the price of a cache read differs by model. One exception to the new default applied in 2.1.257: in Claude apps gateway sessions, the `fable` and `best` aliases kept resolving to Fable 5 for the time being.